"If Anthropic doesn't host the run, we log it ourselves" is the rule a developer at a cycling-gear marketplace wrote before building a custom logger for Slack-started work on company hardware. The rule has two exceptions worth checking first.

The Compliance API remote session endpoints, at `/v1/compliance/apps/sessions/remote`, return sessions from Anthropic-managed cloud environments, plus two kinds that need not run there. Claude Tag sessions started in Slack on a self-hosted runner pool come back with `product_surface` set to `claude_tag`. Sessions in the new projects experience, meaning a project's conversation and its threads, come back as `claude_projects` wherever they run.

Coverage of both products is in beta, and the endpoints serve Claude Enterprise organizations only.